**`retrieve_metadata`: the SDK name for GetFile**

`retrieve_metadata` is how the SDK exposes GetFile, the Claude Files API operation that reads a file's metadata. On the wire it corresponds to a `GET` on the file's path. The same path serves a second operation when the method changes to `DELETE`:

```http
GET /v1/files/{file_id}
DELETE /v1/files/{file_id}
```

The first line is GetFile and the second is DeleteFile, which removes the file. File contents come from a separate operation, DownloadFile, at `GET /v1/files/{file_id}/content`. The Files API needs no beta header.